**Q: Our Claude Enterprise org accepted Anthropic's BAA. So Cowork in the desktop app is covered automatically, right?**

Not automatically. Cowork in Claude Desktop counts as an Eligible Service under Anthropic's Business Associate Agreement (BAA) for versions of the BAA accepted after 12/2/25, and only when the HIPAA configuration has been applied to both Claude Code (local mode) and Cowork (local mode). The HIPAA configuration is an organization setting that the Primary Owner applies, and "local mode" refers to sessions running on a member's own computer.

If that configuration hasn't been applied, members can still use Cowork in Claude Desktop, but the BAA doesn't cover it. Check two things: the date your BAA version was accepted, and whether the configuration is applied to both products.